Which settings actually apply to the organizations beneath a parent organization, and how do most of an organization's security controls stand right now? Claude's Compliance API answers the first with effective settings and the second with Security posture, which includes the attestations shown in the response. Both reads require a Compliance Access Key with `read:compliance_org_data`. That scope alone does not reveal an attestation's author: the user ID, where the endpoint returns it, is readable only if `read:compliance_user_data` is on the key too.